CA registration in the Claude Console is a manual step for an MCP tunnel installed without programmatic access (a research preview feature of Claude Platform). The file to register is `data/ca.crt`, the CA's certificate. Its private key, `data/ca.key`, belongs somewhere durable and secure, because it is needed again to sign a fresh server certificate at renewal time. That time comes on a short cycle: the signing command uses `-days 90` for the server certificate.